Kenji wants to give Claude one tool that carries a list of other tool calls for his real-estate assistant, but he is unsure what to name it and which fields it needs.

The Claude Cookbook recipe of March 5, 2025 defines such a meta-tool for the Claude API. Its name is `batch_tool` and its description is "Invoke multiple other tool calls simultaneously". Its `input_schema` is an object with one required property, `invocations`, an array described as "The tool calls to invoke". Each item is an object with two required strings: `name`, the tool to invoke, and `arguments`, the arguments to that tool. An input of that shape looks like this:

```json
{"invocations": [
  {"name": "get_weather", "arguments": "{\"location\": \"San Francisco, CA\"}"},
  {"name": "get_time", "arguments": "{\"location\": \"San Francisco, CA\"}"}
]}
```

Kenji's code parses each `arguments` string as JSON and runs the calls. The tool is optional when Claude already makes all needed calls in one turn.